Quoting before the estimator has confirmed the bid/no-bid call is possible in the claude-for-manufacturing plugin, but on two conditions: the estimator must say so during the run, and the quote must note that it went ahead on an unconfirmed recommendation. The same handling applies once a previous confirmation has lapsed, with the change also named. The intake form contract ties these rules for the `quote-build` skill to two fields. A `bid_decision_state` of `draft` shows that Gate 2, the confirmation gate, is still unpassed, and a set `bid_decision_reset` shows the lapse.